**An eval with its own sampling settings**

Suppose the runner for a Claude API eval builds its own request, and its sampling parameters differ from those the live app sends. The scores look normal, yet they describe a setup that no user gets. The same risk applies to the system prompt, the tool definitions, the model version and the scaffolding. Diffing all five against what ships, and routing the runner through the application's real entry point, is how eval config is matched to production config.